**Q: We're moving our Claude Managed Agents sessions from a cloud environment to a self-hosted one. Do I need different code to attach memory?**

No. Memory stores, the beta feature that keeps agent memory across sessions, are attached the same way for cloud and self-hosted environments: an entry of type `memory_store` in the `resources` array at session creation. What changes is what else the array may hold. Self-hosted environments accept only `memory_store` resources, so remove other resource types, such as files, from the request.

Check your platform too. On Claude Platform on AWS, sessions on self-hosted environments can't attach memory stores, and Claude Models on Google Cloud (Anthropic managed) doesn't support them for self-hosted sessions either.